Plugins in Claude Desktop v18.35363.2 (2026-12-04) stopped loading connectors from any file, such as `.mcp.json`, that starts with a byte-order mark, an invisible marker at the very beginning of a text file. One group was exempt: plugins that the organization provisions in third-party deployments. For an affected plugin, the plugin's page named the file and said how to fix it.